Claude Fable 5.2 thinking blocks, the `thinking` content that holds the model's reasoning, are tied to the account that produced them. If a request from another account sends them back, the API drops them. Applications that store Messages API conversations and replay them later should send each conversation through the account that generated it, or through an account linked to that one.